# Platform figures in Claude for Financial Advisors

Claude for Financial Advisors is a plugin from Anthropic that gives financial advisors ready-to-run workflows for Claude Cowork. Its skills are plain instructions written in Markdown and JSON, and the plugin holds no client data. When an advisor runs a skill, Claude pulls what it needs from third-party systems through connectors. Some of those systems return analytics that they have computed themselves. The file `partials/rules/platform-analytics.md`, headed "Reading platform analytics", sets out how Claude is to handle such results.

The rules apply to every figure and finding that a connected platform computes about a portfolio and returns. They name the portfolio's allocation and closest model, its risk, its stress scenarios, its fund health and fund ideas, and an exposure breakdown by asset class.

The first rule reads: "Quote what the platform returns rather than recomputing it." The platform's figure is the one that goes into the advisor's document. When a platform returns a breakdown by bucket, meaning one row for each category, Claude is told to quote it row by row as returned. The rows are never re-aggregated into a total of Claude's own.

Comparisons of risk fall under the same rule. The risk of one portfolio relative to another is the active risk that the platform reports for that pair of portfolios, and tracking error is the example the rule gives. Claude is told never to produce that figure by taking two volatilities, one for each portfolio, and subtracting one from the other.